# Pull request: stop rewriting top-level effort in the Haiku 5.5 support bot

## Why

The bot, written with the Claude Python SDK on Claude Haiku 5.5, switched the top-level `output_config` from `high` to `low` for simple follow-ups. A top-level change between requests can invalidate the prompt cache in whole or in part. Per-message effort, a Claude API beta, changes the level without altering anything earlier in the request, so the cached prefix continues to match. It is the preferred approach mid-conversation.

## What changed

```python
response = client.beta.messages.create(
    model="claude-haiku-5-5",
    max_tokens=4096,
    output_config={"effort": "high"},
    thinking={"type": "adaptive"},
    messages=[
        {"role": "user", "content": "Why does my export fail?"},
        {"role": "assistant", "content": "The target folder is read-only."},
        {"role": "system", "content": [], "output_config": {"effort": "low"}},
        {"role": "user", "content": "Restate that in five words."},
    ],
    betas=["mid-conversation-output-config-2026-07-01"],
)
```

- The call is `client.beta.messages.create`, and `betas` names the beta.
- The top-level effort is fixed at `high` for the whole conversation.
- The effort-only `system` entry comes after the `assistant` turn. From that position the level starts at the next `user` turn with new input, here the request for a restatement.
- `thinking` was `{"type": "disabled"}` and is now `{"type": "adaptive"}`.

## Note for reviewers

The thinking edit is required. With `thinking: {"type": "disabled"}`, Claude Haiku 5.5 answers a per-message effort change with a 400 error, and so does Claude Opus 5. Dropping the `thinking` field would also resolve it. Anyone porting this to C# or Go will find the field under the name `Thinking`.